**Q: I'm new to this. What happens when a platform read comes back `PARTIAL`, and why not just retry it?**

The alts-brief skill in Anthropic's Claude for Financial Advisors plugin uses a `PARTIAL` return as far as it goes. Filled fields go into the brief as returned, and each unfilled field is marked "— pending [source]", naming the platform and the reason the read gives. Claude is told never to re-read to fill the gaps. A read stops at `PARTIAL` only where continuing would take a write, which no read in this skill makes, or where every call it made returned an error, which a second read would meet again. A read where some calls were answered and others errored comes back `OK` instead.